**`max_tokens` counts thinking as output**

`max_tokens` is a hard limit on total output, meaning thinking plus response text. This matters for any workload that ran without thinking on Claude Sonnet 4.6, because Claude Sonnet 5 has adaptive thinking on by default and the limit should be revisited. For workloads that previously had thinking off, it is worth trying Claude Sonnet 5 with thinking on and a lower level of the effort parameter, which tunes intelligence versus token spend.